An engineer at a logistics company is wiring Claude into a Go service that summarizes delivery delays. The API key he was handed is not tied to any single workspace, and he needs a way to say which workspace the service's requests are for.

In the Anthropic Go SDK, a client whose key is not scoped to one workspace names the workspace with a header. The header is `anthropic-workspace-id`, its value is the workspace id beginning with `wrkspc_`, and it is set with `option.WithHeader` when the client is created:

```go
import (
    "github.com/anthropics/anthropic-sdk-go/v2"
    "github.com/anthropics/anthropic-sdk-go/v2/option"
)

client := anthropic.NewClient(option.WithHeader("anthropic-workspace-id", "wrkspc_..."))
```

He replaces `"wrkspc_..."` with the real id of the workspace. `WithHeader` lives in the `option` package, so that second import is needed. The condition for this setup is the key's scope: it applies when the key is not scoped to one workspace.